**Q: What clues in a codebase lead the claude-code-setup recommender to each database MCP server?**

The claude-automation-recommender skill's reference, `mcp-servers.md`, ends with a quick table of detection patterns, and three of its rows concern databases. Each row pairs something to look for with an MCP (Model Context Protocol) server, which connects Claude to an external service. Finding `@supabase/supabase-js` suggests Supabase MCP. Either `pg` or `postgres` suggests PostgreSQL MCP. Convex MCP has three possible clues, and any one of them counts: `convex` in the dependencies, a `convex/` directory, or a `convex.json` file. A project that lists `pg` as a dependency, for example, matches the PostgreSQL MCP row, while one containing `convex.json` matches Convex MCP.